**Trimming spend while keeping the model you validated**

Thinking and chains of tool calls can both be scaled back on the Claude API with no change of model. Because that option leaves the model in place, it is tested ahead of moving to a different one. It still exchanges some capability for cost, so each level is measured on the project's eval. The control is the effort parameter, `output_config.effort`, and this ordering holds only for models that offer it.